**Support answer: "I removed the channel, so why do I still find Claude's files and notes?"**

*Ticket.* An administrator removed a Slack channel with the beta Claude Tag API, which serves Claude Enterprise organizations, and received the confirmation. A minute later some data tied to the channel was still around.

*Answer.* The leftovers fall into three groups.

The first group is waiting its turn. A confirmed removal has erased the channel's settings and its Bundle attachments at once. Everything else that removal covers, such as sessions, transcripts, memory, routines and published artifacts, is deleted in the background.

The second group is outside the removal by design. The Bundles that were attached, and their contents, are not deleted; only the attachments are. The Slack channel and its messages stay exactly as they were.

The third group is data that can remain, including:

- files on your self-hosted runners;
- workspace notes that Claude saved from the channel;
- some sessions that were restarted or expired, with their transcripts;
- artifacts that a person now owns, or that were published before the channel got its current ID;
- memory and other data of a channel shared across an Enterprise Grid.

The Claude Tag documentation describes other ways to delete data under "Delete data or request deletion".

One caution applies to Grid-shared channels in future. If Claude must stay off in one, removal is the wrong tool: keep the channel in Claude Tag and limit Claude in it.